`allowed_hosts` (`allowedHosts` in Java and PHP, `AllowedHosts` in C# and Go) is checked against an agent's MCP servers when a Claude Managed Agents (beta) session is created in a `limited` environment. If the agent declares a server, such as the GitHub MCP server, whose host is absent from that list, creation fails with a 400 error. The check is turned off by setting `allow_mcp_servers` to `true` in the environment's networking. That setting is spelled `allowMcpServers` in Java, `allowMCPServers` in PHP, `AllowMcpServers` in C# and `AllowMCPServers` in Go.